**Sending and receiving chat in a Zoom Video SDK web session**

To show incoming chat in a Zoom Video SDK for Web app, subscribe on the `VideoClient` to `chat-on-message`, whose payload is a `ChatMessage`. Changes in chat privilege arrive through `chat-privilege-change` with a `{chatPrivilege}` payload. For outgoing traffic, `send(message)` reaches all participants, `sendToUser(userId, message)` reaches one, `sendFile(file, receiverId)` transfers a file and `downloadFile(fileUrl, options)` retrieves one. These four calls belong to `ChatClient`, as the Zoom plugin's web reference in anthropics/knowledge-work-plugins documents.

```typescript
const client = ZoomVideo.createClient();
client.on('chat-on-message', (payload) => { /* ChatMessage */ });
client.on('chat-privilege-change', ({ chatPrivilege }) => { /* privilege changed */ });
```